**Why did Lex pick Claude over other models?**

Lex chose Claude for three reasons: its tone, its cost and the quality of its output. Anthropic's case study says the AI-powered writing platform reached that decision after experimenting with various large language models, and that Claude became its primary AI model. On tone, founder Nathan Baschez described the output Lex got from Claude as more natural and human-like. On cost, he cited a 50% reduction compared with a competitive model that Lex had previously used.